Before the proxy of a Claude Platform MCP tunnel (research preview) can have a server certificate, there must be a developer-controlled CA to sign it. The quickstart makes one that lasts 3650 days and carries `basicConstraints`, `keyUsage` and `subjectKeyIdentifier` extensions. In Windows PowerShell:

```powershell
openssl req -x509 -newkey rsa:2048 -nodes `
  -keyout data/ca.key -out data/ca.crt `
  -days 3650 -subj "/CN=mcp-tunnel-ca" `
  -addext "basicConstraints=critical,CA:TRUE" `
  -addext "keyUsage=critical,keyCertSign,cRLSign" `
  -addext "subjectKeyIdentifier=hash"
```

The result is the key `data/ca.key` and the certificate `data/ca.crt`, with subject `/CN=mcp-tunnel-ca`.